Swapping the tool set or MCP servers for one live run, without editing the saved agent behind it, is possible in Claude Managed Agents (beta). Attaching vaults mid-run is not: `vault_ids` has to be supplied at session creation. For `tools` and `mcp_servers`, the change applies to the single running session and the agent object stays as it was. The method for this is `sessions.update()`.